The head of a university lab group worries that a student could use a month's allowance with Anthropic in the first few days. She asks the lab's sysadmin whether the cap can reset over a shorter stretch of time.

It may be possible. The `anthropic_beta_spend_limit` resource in the Anthropic Terraform provider (public beta) has an optional `period` argument, the length of the window the limit resets over. The `amount` caps spend within each period. The available values are "daily", "monthly" and "weekly".

```terraform
resource "anthropic_beta_spend_limit" "example_beta_spend_limit" {
  amount = "50000"
  scope  = { user = { user_id = "user_01WxYzAbCdEfGhJkMnPqRsTu" } }
  period = "weekly"
}
```

Not every organization can use every period. On an existing limit this matters, because changing `period` deletes the old limit before creating the new one. If the API refuses the new value, no limit is in place until the next successful apply.